"Ranked by savings ceiling, not application order" is the caption on the lever shortlist table in a Claude API cost-optimization report produced by `/claude-api cost-optimize`. A lever is one technique for reducing spend, and the table sorts levers by their savings ceiling. The diffs that implement those levers are numbered separately, in application order. The caption exists so that nobody misreads the table's row order as the sequence in which the diffs get applied.